A capital projects engineer is comparing a recently installed lathe with the older ones beside it. Over the past year the new lathe shows fewer lost minutes, and he would like to use that to justify buying another. His colleague points out that the lathe was not running for the whole year.

The bad actor mode of the breakdown-diagnosis skill in the Claude for Manufacturing plugin, which ranks assets by the downtime they cause, addresses this directly. It tells Claude to state the time window and to check that every asset has data across all of it. Its example is an asset commissioned two months into a twelve-month window, which will look better than it is. Claude is to report such an asset's actual coverage rather than its apparent total, so the engineer sees that the lathe's figures span a shorter period.